**Which version and beta values accompany a request for a session's threads**

The values `2026-10-21` and `managed-agents-2026-04-01` appear in every example call to List Session Threads (`GET /v1/sessions/{session_id}/threads`), part of the Claude API's Managed Agents beta. The date goes in the string header `anthropic-version`. The Managed Agents value goes in `anthropic-beta`, whose type is an array of `AnthropicBeta`. Both headers are optional, as is a third string header that the endpoint accepts, `anthropic-workspace-id`.